Continuing a multi-turn conversation on the beta Messages interface of the Claude API means adding Claude's reply to the history before the next request. A Go developer might look for a constructor called `NewBetaAssistantMessage`, but the Anthropic Go SDK does not include one. The response object converts itself instead, through `resp.ToParam()`, and this is also the pattern used with compaction (beta):

```go
// params is an anthropic.BetaMessageNewParams
// resp came from client.Beta.Messages.New(ctx, params)
params.Messages = append(params.Messages, resp.ToParam())
```